Listing sponsor tiers in Zoom Events uses the granular OAuth scope `zoom_events:read:list_sponsor_tiers`, which sits beside five scopes for working with exhibitors. An app creates an exhibitor with `zoom_events:write:exhibitor`, gets one with `zoom_events:read:exhibitor`, lists them with `zoom_events:read:list_exhibitors`, updates one with `zoom_events:update:exhibitor` and deletes one with `zoom_events:delete:exhibitor`. All six have an `:admin` variant, and the Zoom plugin in anthropics/knowledge-work-plugins lists them under Exhibitors.